**Route names and internal URLs in a Claude Enterprise MCP tunnel**

Every route in a Claude Enterprise MCP tunnel on Docker Compose has two parts: a name and the internal URL of a server in your network. The name uses lowercase letters, digits, and hyphens. The URL takes the form `scheme://host:port` and carries no path. If the scheme is `https://`, the proxy (`mcp-proxy`) also needs either `include_system_cas` or a mounted `ca_file` from its proxy settings. The tunnel stack requires a minimum of one route.

```yaml
routes:
  docs: http://docs-mcp.example.corp:8080
```